**Borrowed schema files and an optional field**

To save time, a sports league app reused schema definitions from another internal project for its match summaries. The "overtime score" field carries the keyword `nullable`. With structured outputs, where the response is meant to follow a supplied schema, Claude Sonnet 5.5 took the definition without complaint. After the change to `claude-sonnet-5-6`, the same request comes back as a 400 error.

The cause is the keyword. `nullable` isn't part of JSON Schema, and Claude Sonnet 5.6 returns a 400 error for most keywords outside JSON Schema. The rule covers structured outputs and strict tool use alike.

The developer has to remove or replace `nullable` and should scan every schema, including those on strict tools, for other nonstandard keywords. Acceptance by Claude Sonnet 5.5 doesn't show that a keyword will work on Claude Sonnet 5.6.